**Q: I'm writing a parser for the Claude API call that lists a role's permissions. Do I get back a bare array, or something wrapped?**

You get a wrapped object. The List Compliance Role Permissions endpoint (`GET /v1/compliance/organizations/{org_uuid}/roles/{role_id}/permissions`) returns three top-level fields:

- `data` is an array of permission objects.
- `has_more` is a boolean.
- `next_page` is a string or null, so your type for it needs to be nullable.

A 200 response looks like this:

```json
{
  "data": [
    {
      "action": "claude_code",
      "resource_id": "a1b2c3d4-e5f6-4789-a012-3456789abcde",
      "resource_type": "organization"
    }
  ],
  "has_more": true,
  "next_page": "cGFnZV90b2tlbl9leGFtcGxlXzE3MzQ1Njc4OTA="
}
```

Read the permissions from `data`. The other two fields handle pagination.